**The failure path of `build-env.md`**

`build-env.md`, an example Claude Code plugin command in the plugin-dev plugin's command-development skill (anthropics/claude-plugins-official), tells Claude what to do if its validations fail. Claude is to say which validation failed, give the expected values or locations, suggest corrective actions and document troubleshooting steps. Helpful error messages and graceful failure handling are among the features listed for the example.

```markdown
If validations fail:
- Explain which validation failed
- Provide expected values/locations
- Suggest corrective actions
- Document troubleshooting steps
```